A documentary editor opens the output from transcribing an interview and finds a long, nested file when he wanted only the spoken words. He has been scrolling through it and copying text out by hand.

The Claude Cookbook's Deepgram notebook (Python, published April 10, 2024) shows where the plain text sits in the JSON returned by Deepgram, the speech-to-text service. It loads the saved file with `json.load` and follows one path:

```python
import json

def get_transcript(transcription_file):
    with open(transcription_file) as file:
        data = json.load(file)
        result = data["results"]["channels"][0]["alternatives"][0]["transcript"]
        return result

message_text = get_transcript("transcript.json")
```

The path goes into `results`, takes the first item of `channels`, then the first item of `alternatives`, and reads its `transcript` field. The notebook uses this same lookup twice: once to print the transcript for reading, and once to build the message that it sends to Claude for interview questions.